**Lab exercise: measure how much `claude-opus-5-6` generates**

*Aim:* use the Anthropic Python SDK to request a long output without computing the input size, then identify which limit ended the response.

*Background:* a response can be bounded by the request's `max_tokens` or by the model's context window. The `stop_reason` field of the Claude Messages API response reports which one applied, so input tokens need not be counted in advance.

*Procedure:* run this with a short prompt, then with a very long one.

```python
response = client.beta.messages.create(
    model="claude-opus-5-6",
    messages=[{"role": "user", "content": prompt}],
    max_tokens=20000,
)

match response.stop_reason:
    case "model_context_window_exceeded":
        outcome = "context limit reached"
    case "max_tokens":
        outcome = "max_tokens reached"
    case _:
        outcome = "natural completion"

print(response.usage.output_tokens, outcome)
text = next((block.text for block in response.content if block.type == "text"), "")
```

*Interpreting results:*

1. "Context limit reached" shows that the output is the maximum possible for that input size. Treat the text as truncated.
2. "max_tokens reached" shows that exactly the requested number of tokens was generated.
3. The default case is treated as a natural completion.

In all three outcomes, `response.usage.output_tokens` is the count of generated tokens.

*Questions:*

**Why 20000?** The call does not stream, and the Python SDK requires streaming for `max_tokens` above about 21k. The value sits just below that threshold.

**What is `text` when the response contains no text block?** It is an empty string, the default given to `next`.

**What if there are several text blocks?** Only the first one's text is returned.

*Scope:* a request that enables Resumable Messages (beta) follows that feature's own steps for `max_tokens` and `model_context_window_exceeded` stops.